A forum answer lands in the chat of a company that makes scheduling software for piano tuners. It contains a ready-made snippet for managing Claude resources as infrastructure code, and the plugin it installs has "anthropic" in its name but comes from an unfamiliar publisher.

That snippet should be turned down. Claude Platform has exactly one official Terraform provider, published on the Terraform Registry as `anthropics/anthropic`, with its code in the GitHub repository `anthropics/terraform-provider-anthropic`. The publisher matters because a provider, the plugin that Terraform runs to manage a service, executes with the user's credentials. The official provider is in beta, and the root module declares it like this:

```hcl
terraform {
  required_providers {
    anthropic = {
      source  = "anthropics/anthropic"
      version = "~> 0.3.0" # replace with the newest minor version on the Registry
    }
  }
}
```